**From `repo/change_risk` in a rule to its definition**

A Claude Approvals rule that mentions `repo/change_risk` is pointing at a custom classifier, and the part after `repo/` is a folder name. To make such a name work, create a folder called `change_risk` under `.claude/classifiers/` in the repository. Folder names may use only lower-case letters, digits, and underscores. Inside it, save the question for the Claude model and its possible answers in a file named `def.yml`. This applies to Claude Approvals in its public beta, which is open to Team and Enterprise organizations.